Claude has asked a parcel-tracking bot for the status of two shipments in one reply. The bot's Go code has looked both up, and the developer now needs to hand the answers back so the conversation can continue.

Two helpers in the Anthropic Go SDK cover this. `anthropic.NewToolResultBlock(id, content, isError)` builds a `tool_result` block, the piece that carries a tool's output to Claude. Its first argument is the ID of the tool call being answered (`block.ID`), the second is the content, and the third says whether the result is an error. Tool results travel in a user message, and `anthropic.NewUserMessage(blocks...)` is variadic, so both shipments go back in a single turn:

```go
// for each tool call
toolResults = append(toolResults,
    anthropic.NewToolResultBlock(block.ID, result, false))

// after all calls
messages = append(messages, anthropic.NewUserMessage(toolResults...))
```

Here `toolResults` is a `[]anthropic.ContentBlockParamUnion`.